A product designer assumes that adding AI to a security tool means adding a chat window where analysts type questions. His colleague points him to a company that took another path: Kai, a cybersecurity startup whose platform uses Claude to investigate, triage and remediate security findings autonomously.

In the Kai case study on claude.com, co-founder and CTO Damiano Bolzoni described the design and its purpose. "We implemented Claude, and LLMs in general, as a fully autonomous system rather than as a chatbot," he said. "That allowed us to use LLMs in sensitive and complex workflows while keeping control, auditability, and reliability." LLMs are large language models. In Kai's system, a deterministic layer called the harness prepares raw security data before Claude Sonnet and Opus models analyze it.